The **AWS role** connection type in Claude Tag's Federated agent access has AWS itself accept Claude's identity token, through an IAM OIDC identity provider. AWS then issues temporary credentials for a role, and that role's trust policy names both Anthropic's issuer and your organization. This is the type to choose when Claude should call AWS APIs under a role that you govern with IAM.